Some replies list yearbook portraits as bullet points, others bury the numbers in a sentence, and an alumni site's cropping script breaks whenever the wording changes. The developer wants Claude's positions in a form that a program can load directly.

Structured outputs is the Claude Platform feature for this. The developer defines a schema, and Claude returns coordinates as machine-readable JSON instead of prose. A natural schema gives each detected element an `[x1, y1, x2, y2]` array holding its top-left and bottom-right corners. With field names of the developer's own choosing, a reply could look like this:

```json
{"portraits": [{"box": [40, 62, 190, 250]}, {"box": [215, 62, 365, 250]}]}
```

The schema governs the format only. The prompt should still ask for absolute pixel coordinates, and those values refer to the page after Claude resizes it, so pre-resize the scan or rescale the numbers before cropping.